**Q: I'd like a small admin script that prints the history of a Claude Managed Agents agent with timestamps. Possible in PHP?**

Yes. The PHP SDK lists an agent's versions through `$client->beta->agents->versions->list()`, which takes the agent ID. Chain `pagingEachItem()` onto it and loop over all versions:

```php
foreach ($client->beta->agents->versions->list($agent->id)->pagingEachItem() as $version) {
    echo "Version {$version->version}: {$version->updatedAt->format(DateTimeInterface::ATOM)}\n";
}
```

Each item has a `version` and an `updatedAt`. The second is a date-time object rather than a string, so call `->format(DateTimeInterface::ATOM)` to print it. The list grows over time because each update that changes the agent creates a new version, and the agent object is immutable per version.